Binding a Vault role to the server's Kubernetes service account is part of setting up Kubernetes login to HashiCorp Vault for a self-hosted Claude Managed Agents server (`secret_store.type: hashicorp_vault`). The server must then be told that role through `secret_store.kubernetes.role` (`CMA_SECRET_STORE__KUBERNETES__ROLE`). Every login presents the service account token at `/var/run/secrets/kubernetes.io/serviceaccount/token`, unless `secret_store.kubernetes.service_account_token_file` gives another path. If Vault mounts the method somewhere other than `kubernetes`, state the location in `secret_store.kubernetes.mount_path`.